**How can I tell that my EFS bucket is really receiving the data?**

*We have Legacy ZDR, so I assume nothing can land on Anthropic's side meanwhile.*

That assumption is unsafe. With Enterprise Frontier Safeguards (EFS, in beta on Claude Platform), Sealed Safety Data (encrypted prompts, responses, and model reasoning) might go to Anthropic-managed storage until your bucket selection takes effect. This holds even for new workspaces and with a Legacy Zero Data Retention (ZDR) arrangement.

Send only test requests with no sensitive data until 10 minutes after the first new object arrives under `slab/` or `safeguards-data/slab/`. If another workspace already writes to that bucket, ask your account team first.

One exception exists: for an existing **Legacy ZDR** workspace getting its first bucket, Anthropic retains no more of its data than on Legacy ZDR until the selection takes effect.